`activity_types[]` is a filter on the Claude Compliance API's Activity Feed, which is served at `GET /v1/compliance/activities`. The values it takes are activity-type strings, and `claude_chat_created` is one example. Activity-type strings cited in the fixes for Compliance API 404 errors can be passed to this filter.